A game developer named Tomasz uses an asset-pipeline MCP server with Claude Code. The server keeps offering an optional question mid-task, and he turns it down by hand each time. He wants the refusal sent automatically.

He can do that with an Elicitation hook, the Claude Code hook that runs when an MCP server requests user input during a task. To decline, the hook exits 0 and prints this JSON:

```json
{
  "hookSpecificOutput": {
    "hookEventName": "Elicitation",
    "action": "decline"
  }
}
```

The MCP server then receives `decline`, and no dialog appears. Cancelling is a separate outcome: if the hook returns `"action": "cancel"` in the same structure, the server receives `cancel` instead. Tomasz picks the value according to which response he wants the server to get. The hook's matcher matches the MCP server name, so he can limit it to this one server.